# How to create, run and pause a Managed Agents deployment in Rust

These steps use the Anthropic Rust SDK, where deployments are in the beta namespace under `client.beta().deployments()`. That accessor has eight methods: `create`, `retrieve`, `update`, `list`, `archive`, `pause`, `run` and `unpause`.

1. **Create the deployment.** `create(DeploymentCreateParams)` sends `POST /v1/deployments` and returns `BetaManagedAgentsDeployment`.

2. **Inspect or edit it.** `retrieve(DeploymentRetrieveParams)` sends a GET and `update(DeploymentUpdateParams)` sends a POST, both to `/v1/deployments/{deployment_id}` and both returning `BetaManagedAgentsDeployment`. For the collection, `list(DeploymentListParams)` calls `GET /v1/deployments` and returns `Page<BetaManagedAgentsDeployment>`.

3. **Run it.** `run(DeploymentRunParams)` sends `POST /v1/deployments/{deployment_id}/run`. What comes back is a run object, `BetaManagedAgentsDeploymentRun`, and not the deployment.

4. **Read runs afterwards.** Switch to a different accessor, `client.beta().deployment_runs()`. Its `retrieve(DeploymentRunRetrieveParams)` calls `GET /v1/deployment_runs/{deployment_run_id}` and returns `BetaManagedAgentsDeploymentRun`. Its `list(DeploymentRunListParams)` calls `GET /v1/deployment_runs` and returns `Page<BetaManagedAgentsDeploymentRun>`.

5. **Change its state.** `pause(DeploymentPauseParams)`, `unpause(DeploymentUnpauseParams)` and `archive(DeploymentArchiveParams)` POST to `/v1/deployments/{deployment_id}/pause`, `/unpause` and `/archive`. Each of the three returns `BetaManagedAgentsDeployment`.

Steps 3 and 4 use two accessors. Here `run_params` is a `DeploymentRunParams` and `lookup_params` is a `DeploymentRunRetrieveParams`, both built earlier:

```rust
let started = client.beta().deployments().run(run_params).await;
let fetched = client.beta().deployment_runs().retrieve(lookup_params).await;
```

The deployments accessor has no `delete` method, so no step here deletes the deployment.